**So I'm poking around the TomTom Maps plugin for Claude and I assumed it would have one catch-all search tool for finding places. Is that how it works?**

It is split more finely than that. The TomTom Maps MCP Server's search tools, as shown on its Claude marketplace listing, include seven separate entries: tomtom-fuzzy-search, tomtom-poi-search, tomtom-nearby, tomtom-poi-categories, tomtom-area-search, tomtom-ev-search and tomtom-search-along-route. Two of those, tomtom-nearby and tomtom-poi-categories, do not have the word "search" in their names, so they are easy to miss when you scan the list. Search is one of the TomTom location services that the listing says the server gives access to, along with routing, traffic and dynamic map rendering.